Two weeks before a customer rollout, the product manager of a meeting-notes tool finds a set of Claude Platform rules about promptable and non-promptable offerings and wonders whether they cover her launch.

The answer turns on what her company passes along to the businesses that buy the tool, which Claude Platform calls end customers. These requirements apply when a company offers Enterprise Frontier Safeguards (EFS) to its own end customers. If that is the plan, she should first settle whether the notes tool is a promptable or a non-promptable offering, because most of the requirements depend on that classification.

If the plan is zero data retention (ZDR), she begins somewhere else. For ZDR, the starting point is checking which end customers are eligible.